Claude in Chrome should be kept away from sensitive workflows, according to Anthropic's recommendations. The areas to skip are banking, financial transactions, health records, password management, anything involving sensitive personal data, and credentials the user wouldn't share. Anthropic suggests starting with trusted sites and familiar workflows. Use of the extension must also comply with Anthropic's acceptable use policy.